A developer of a tutoring app wants a quick side lookup each time a student sends a question. His callback starts a second agent run, reusing the app's shared configuration object, and the app hangs while spawning run after run.

The callback is a `UserPromptSubmit` hook in the Claude Agent SDK. When it calls `query()` with options that register the same hook, the inner call runs the hook again, which can loop forever. The fix is to omit the hook from the options passed to that inner `query()` call. In TypeScript:

```typescript
const lookup: HookCallback = async (input, toolUseID, { signal }) => {
  for await (const message of query({
    prompt: "Summarize the course notes",
    options: {} // does not register lookup
  })) {
    console.log(message);
  }
  return {};
};

const mainOptions = {
  hooks: { UserPromptSubmit: [{ hooks: [lookup] }] }
};
```

Only the outer call receives `mainOptions`.